**Why your own function is missing from the trace**

Gareth wrote an inventory lookup for a bike shop's assistant and calls it from his own loop whenever the model asks. His Claude API traces show the requests but never the lookup.

The Claude API emits no tool span when the model asks to use a tool that the application runs, such as a custom tool. The OpenTelemetry span for such tools is `anthropic.custom_tool_use <tool>`, where `<tool>` is the tool's name, and only the Anthropic SDK emits it. It covers each use of a tool that the application defines and a tool runner runs.

To get the span, Gareth should set up OpenTelemetry with the Anthropic SDK and let an SDK tool runner run the tool in place of his hand-written loop. For a tool he named `check_stock`, the span would be `anthropic.custom_tool_use check_stock`.